About 195k words separate the two estimates of how much text fits in 1M tokens on Claude models. The lower figure, roughly 555k words or 2.5M Unicode characters, applies to the current tokenizer, which converts text to tokens and arrived with Claude Opus 4.7. The higher figure, around 750k words, applies to models that came before it. Claude Opus 4.6 is one of those earlier models, so its 1M-token context window takes the higher estimate.